A request to the Claude Messages API is served by a model and may be processed by safety classifiers and abuse-detection pipelines. That work is automated, and the safety systems involved run in a secured pipeline where no person has interactive access. It therefore leaves no record of a human view in the Compliance API Activity Feed. Under Access Transparency, only a view by Anthropic personnel produces an `anthropic_access` activity.